Routines in Claude Code are loops moved to the cloud, created with the `/schedule` command (a research preview as of June 30, 2026). The article "Loop engineering: Getting started with loops," published on that date, advises against running routines more often than needed. As part of managing token usage, it says a routine's interval should match how often the thing it watches actually changes.